**Batch requests that need fixing before a retry**

Leaving out `max_tokens`, or including `stream`, which batches don't support, makes a request in a Claude API Message Batch fail. In cases like these the fault lies in the format or content of the request itself, so it has to be corrected before it goes into a new batch. The result comes back with type `errored`, which isn't billed, and carries the error type `invalid_request_error`.